`/ai-governance-legal:policy-monitor` is a command in the `ai-governance-legal` plugin of Anthropic's claude-for-legal repository.

```
/ai-governance-legal:policy-monitor
```

It works in two ways: it runs a weekly sweep for AI policy drift, or it answers a direct query about a proposed new practice. The policy-monitor skill crawls outputs for practice drift and drafts updates to the AI policy language.